A company builds a Claude tool that summarizes patient charts for clinics. It has a Business Associate Agreement (BAA) with Anthropic, and its developer assumes that the agreement clears the way for letting clinics hold and review their own safety data.

It does not. The feature in question is Enterprise Frontier Safeguards (EFS), which puts safety data in a bucket held by the vendor or its customer; offering it to customers is in beta. On Claude Platform, accepting the terms opens EFS only to organizations that don't process protected health information (PHI). Having a BAA with Anthropic leaves that rule unchanged, so an organization processing PHI gains no EFS access by accepting the terms.

Switching clouds does not help this company either. With a BAA, EFS is not currently available on Amazon Bedrock or on Claude Models on Google Cloud (Google managed).